**Code Review for Claude Code: setup for github.com**

Code Review for Claude Code is set up by an Owner or Primary Owner of a Team or Enterprise plan (not available with zero data retention):

1. Go to Organization settings > Claude Ship (claude.ai/admin-settings/claude-ship).
2. Turn on the switch under Review, then click "Turn on." If a "Connect GitHub" window opens, click "Connect" and authorize Claude.
3. Install the Claude GitHub App.
4. Choose the repositories to enable.
5. Set each repository's trigger in the **Review Behavior** dropdown.

Repositories on a self-hosted GitHub Enterprise Server (GHES) instance have a separate setup guide.